Seven steps lead from the user's input to a finished bond futures basis report in the LSEG Financial Analytics Plugin. After gathering input, Claude prices the future and then the cheapest-to-deliver (CTD) bond. It next computes the implied repo rate, tracks the basis historically and brings in sovereign credit context. Synthesizing the report comes last. This sequence is the workflow laid out by the plugin's `/analyze-bond-basis` command.